**I'm new to configuring @Claude. We have ten channels that all need an identical setup, so I assume I create ten channel agent scopes and fill each one in?**

No, one workspace agent scope covers that case. The `config-guide` skill in Anthropic's claude-tag-troubleshoot plugin for Claude Code prefers workspace agent scopes over per-channel agent scopes for shared configuration, and it uses your exact situation as its example: when ten channels need the same setup, configure a single workspace agent scope. Settings in @Claude inherit from organization to workspace to channel. Channel agent scopes still have a place, but the guide reserves them for genuine per-channel differences, such as a different default repo or an instruction specific to one channel.